# Decision guide: SDK helper or a hand-written `thread` field?

A message thread (beta) on the Claude Messages API keeps a conversation on the server briefly so that follow-up requests send only what is new. You can set the `thread` request field yourself or let an SDK helper manage it. The helper is the preferred route, and these questions settle the choice.

**Is the installed SDK recent enough?** The helper, the `thread` request parameter and the tool runner's `thread` option all arrive in the same releases:

| Language | Package | Minimum release |
| --- | --- | --- |
| Python | `anthropic` | 2.2.0 |
| TypeScript | `@anthropic-ai/sdk` | 1.2.0 |
| Go | `github.com/anthropics/anthropic-sdk-go/v2` | v2.2.0 |
| C# | `Anthropic` | 13.2.0 |

Java needs 3.2.0, PHP needs 1.2.0 and Ruby needs 2.2.0.

**Is the project in Rust?** Then there is no helper to choose. The Rust SDK exposes the `thread` parameter only, and the application handles the rest.

**What does the helper take over?** It attaches the beta header, creates the thread when the first turn goes out, omits `system` and `tools` from the requests that continue the thread, and holds the complete conversation in memory. It also handles recovery: on `thread_not_found`, `thread_already_continued` or `thread_continue_in_flight`, it replays the conversation, meaning it resends everything, one time.

**What stays with hand-written code?** All of those chores. The header `message-threads-2026-08-12` has to be on every request of the thread, and the application must keep each message so that it can send the full conversation in a new create request when a thread is lost.